A new hire at a garden planning app inherits a half-finished Claude storage setup with no notes. She runs the registration for the team's Amazon S3 bucket, gets refused, and suspects that her predecessor got there first.

With customer-owned storage in Enterprise Frontier Safeguards (EFS, in beta), registering a bucket creates an External Storage, Anthropic's record of it. Anthropic refuses a second registration of the same bucket, so repeating the call won't help. She can find the existing record by listing the organization's External Storage through the Admin API:

```
GET /v1/organizations/external_storage
authorization: Bearer $ANTHROPIC_AUTH_TOKEN
anthropic-version: 2026-10-21
anthropic-beta: efs-2026-10-01
```

The token needs the `org:admin` scope and must belong to an account with the admin role. Once she finds the record for her bucket, she keeps its `id`, which starts with `estrg_`, for the remaining steps.